**Design note: loose and strict typing of MCP request parameters**

A TypeScript implementation of the Model Context Protocol (MCP) schema version 2026-07-28 deals with request data at three levels of strictness, and keeping them apart makes validation clearer.

**The envelope is permissive.** `JSONRPCRequest`, the message that expects a response, requires `jsonrpc: "2.0"`, an `id` of type `RequestId` and a `method` string. Its `params` field is optional and typed `{ [key: string]: any }`. Envelope validation can therefore confirm those three required fields and check that `params`, if present, is an object with string keys, while saying nothing about the values.

**A named params type is strict.** `InputResponseRequestParams` spells out its fields:

```ts
interface InputResponseRequestParams {
  _meta: RequestMetaObject;
  inputResponses?: InputResponses;
  requestState?: string;
}
```

It inherits the required `_meta` from `RequestParams`, while `inputResponses` and `requestState` are optional. A request with no `_meta` can pass the envelope check and still fail as `InputResponseRequestParams`, so the two checks belong in separate steps.

**Generic JSON has its own types.** `JSONObject` is `{ [key: string]: JSONValue }`, a map from string keys to JSON values, and `JSONArray` is `JSONValue[]`, a list of them. `JSONValue` covers strings, numbers, booleans, `null` and the two containers themselves. `JSONObject` resembles the envelope's `params` type, but its values are limited to `JSONValue` where `params` allows `any`.

The resulting design validates the envelope first, narrows `params` to a named type such as `InputResponseRequestParams` where that type applies, and uses `JSONObject` and `JSONArray` for free-form JSON data.